**I've been assuming that any file Claude touches in an Agent Skill gets copied into the conversation. True for everything?**

That holds for reference files but not for scripts that Claude runs. The two kinds of bundled file reach the context window differently.

When Claude reads a reference file, say `reference.md` in a PDF Skill, the file's contents enter the context window. When Claude uses a script such as `extract_fields.py`, it runs the file through bash, and only the output comes back into context. The script's code stays out.

For budgeting, size a reference file by its full text and a script by what it prints. Neither one costs any tokens until Claude accesses it.